A new hire fills in a part breakdown by hand and marks it as reworked from an earlier job's model, but leaves blank which model that was. The quote comes back without hours from his model, and he asks his supervisor what went wrong.

The claude-for-manufacturing plugin's geometry estimate contract covers this case. When `origin` is `adapted_from_prior` and `base_model_ref` is null, the `quote-build` skill blocks rung 3 of its hours ladder, the hours derived from the model, for that line. The reason is that an adapted model that does not say what it was adapted from cannot be checked. A complete record names the prior model, as the contract's sample does:

```yaml
model:
  origin: adapted_from_prior
  base_model_ref: "fusion://Fairview/parts/PN-4402-A v7 (version read again after the run: v7)"
```